**How do I stop people from using Claude Desktop on work computers with accounts that aren't in our company's organization?**

Set `forceLoginOrgUUID` in the Claude Desktop policy, the settings your device management tool installs on macOS or Windows computers. It's one of the four keys in Anthropic's sample for Cowork (local mode) under the HIPAA configuration on Claude Enterprise. The value is your organization ID, which an Owner can copy from claude.ai admin settings at claude.ai/admin-settings/organization.

Once a member of that organization signs in, Claude Desktop switches them to the organization. Anyone else sees a page reading "This account is not approved by your enterprise admin" and can only log out. Check the ID before you deploy, because a value Claude Desktop can't read as an organization ID blocks everyone on that computer.